**Looking up refunds in conversation with Claude**

Refund questions from a Razorpay merchant can be asked in natural conversation with Claude, and four tools carry the word refund in their names. These are `fetch_refund`, `fetch_all_refunds`, `fetch_multiple_refunds_for_payment` and `fetch_specific_refund_for_payment`. The four make up the refund group of the Razorpay plugin, which appears in the Claude marketplace on claude.com with 24 tools in total.